**Q: When Claude asks for a tool in the Agent SDK, who runs it? And why am I seeing "user" messages that I never typed?**

The Claude Agent SDK (TypeScript or Python) runs each tool that Claude requests and collects the results. After a tool executes, the SDK yields a `UserMessage` that carries the tool's output, which explains the messages you didn't write. Each set of tool results is fed back to Claude so that it can make its next decision. For example, if Claude calls `Bash` to run `npm test`, the SDK executes the command and yields a `UserMessage` with the test output. The SDK also emits a `UserMessage` for any user input that you stream mid-loop.